An engineer on a small tooling team has been asked to check that notifications arriving through a channel reach Claude Code as intended. She wants a place to try that flow on her laptop before she connects anything else, and she needs to know whether such a thing already exists.

Fakechat, a plugin in the Claude plugin marketplace, was made for this job. Its stated purpose is "testing the channel notification flow," and it does so through a web chat served on localhost, which is her own machine. The listing calls it a test surface for Claude Code, meaning a place to exercise the flow and watch it work. She can install Fakechat from its marketplace page on claude.com and use the local chat for her checks, without bringing in a third-party service.